The lift maintenance log at a ski resort is served from an internal name that resolves to an address in `172.16.0.0/12`. The resort's own IT staff manage the DNS records, and a developer wants an agent to read the log.

By default, self-hosted Claude Managed Agents reaches an allowed Model Context Protocol (MCP) server, a service that gives agents tools, only at a public address. For a hostname resolving into `10.0.0.0/8`, `172.16.0.0/12`, or `192.168.0.0/16`, the developer lists it twice and applies the change. The `mcp.private_hostnames` entry carries no port:

```yaml
mcp:
  allowed_hostnames:
    - mcp.internal.example.com
  private_hostnames:
    - mcp.internal.example.com
```

A hostname should be listed as private only by someone who controls its DNS records, because whoever controls them can point the server at other private addresses in the network.